**Eight facts about an artifact version in one JSON object**

The artifact's ID, its type, its chat, the version's creation time, a content hash, a byte size, a title and the version's own ID all arrive together in a single JSON object from the Claude API. Their field names, in that order, are `id`, `artifact_type`, `claude_chat_id`, `created_at`, `md5`, `size_bytes`, `title` and `version_id`. This object is the 200 response of the compliance endpoint Get artifact metadata, `GET /v1/compliance/apps/artifacts/{artifact_version_id}`.